**I wrote a Go helper that takes a group's Claude Code managed settings object. It accepts what `RBACGroups.Get` gives me, so I assumed the items from `List` would fit as well. Why don't the types match?**

The two methods return different types in the Anthropic Go SDK. On the beta service `client.Beta.Organization.ClaudeCode.ManagedSettings.RBACGroups`, `Get` calls GET /v1/organizations/claude_code/managed_settings/rbac_groups/{rbac_group_id} and returns `*anthropic.BetaClaudeCodeRBACGroupManagedSettings`. `List` calls GET /v1/organizations/claude_code/managed_settings/rbac_groups and returns a cursor-paginated page of a summary type, `*pagination.PageCursor[anthropic.BetaClaudeCodeRBACGroupManagedSettingsSummary]`.

```go
svc := client.Beta.Organization.ClaudeCode.ManagedSettings.RBACGroups

var listParams anthropic.BetaOrganizationClaudeCodeManagedSettingRBACGroupListParams
page, err := svc.List(ctx, listParams)

var query anthropic.BetaOrganizationClaudeCodeManagedSettingRBACGroupGetParams
settings, err := svc.Get(ctx, rbacGroupID, query)
```

When your helper needs the non-summary type for an RBAC (role-based access control) group, fetch it with `Get` and that group's ID.